**Q: I just installed the Code Modernization plugin in Claude Code, and honestly I haven't decided whether we want an upgrade or a rewrite. Where do I begin?**

Open a folder for the work and type the entry command:

```
/code-modernization:modernize
```

It asks a couple of short questions about what you want to do with your code, finds the code, shows the road ahead, and gives you the exact first command to run. Your answers are written once to `INTENT.md`. Every later command reads that file, so nothing is asked twice.

Since you are undecided, choose the option *Understand it first*. It delivers the assessment, the map, the business rules and a plan, and no code is rebuilt.